**My managed agent only reviews code in a mounted repository. Is it fine to reuse a GitHub token that has write access, since the agent won't be told to push?**

Use a narrower token. In Claude Managed Agents (beta), code in the sandbox can fetch from the mounted repository and push to it with that token for the entire session. Whether your instructions mention pushing doesn't change what the token permits. Create a fine-grained GitHub token carrying the minimum permissions for the job, and for a review-only agent leave write access off. Grant write access only for an agent that has to push.